Search result content blocks, a Claude API feature, can be used on Amazon Bedrock without a beta header. This has been the case since November 21, 2025. A beta header is the request header that opts a call into a feature still in beta, and a Bedrock request that includes search result content blocks does not need one.